The mobile access setting for Claude Team and Enterprise plans controls access to an organization from the Claude mobile apps. On Dec 9, 2026, the Claude changelog announced that this setting had been extended to three more channels: claude.ai opened in phone and tablet browsers, push notifications sent to the mobile apps, and Claude Duet voice calls.